**Who decides that a line of evidence is covered**

Judging whether a source has been adequately covered in an internal investigation is the attorney's call. For that reason, when incoming interview notes or documents match a checklist item, Claude is directed to put the choice to the attorney, complete or in-progress, and not to close the item automatically. The rule is the last step of "Add data" mode in the internal-investigation skill, part of the employment-legal plugin in Anthropic's claude-for-legal GitHub repository.